Third-party licenses and restrictions, such as related patents and trademarks, have to be detailed in full when someone contributes to Anthropic's claude-code-playground, provided the contributor is personally aware of them and they are tied to some part of the contribution. Contributors also state that each piece of work is their own original creation, while work submitted on behalf of others follows section 7 instead. Both points are representations made under Section 5, headed Original Creation, of the project's Individual Contributor License Agreement v2.2.